**What does each item from `getSessionMessages()` look like? TypeScript won't let me read properties off `message`.**

Each item is a `SessionMessage`, and in the TypeScript Agent SDK it has six properties. `type` is the role: `"user"`, `"assistant"` or `"system"`, with `"system"` appearing only when `options.includeSystemMessages` is `true`. `uuid` uniquely identifies the message, and `session_id` names the session it belongs to.

`message` carries the raw payload from the transcript. It is typed `unknown`, which is why the compiler objects; narrow the value before you access anything on it. The last two properties, `parent_tool_use_id` and `parent_agent_id`, are both `string | null` and describe where subagent messages came from. `parent_agent_id` requires Claude Code v2.1.202 or later.